A whole migration test ran without its guardrails, and nothing raised an alarm. That happened on 2026-06-11, when tinyexpr, a C expression parser of about 730 lines, was ported to Rust as Run 2 of the Claude Code Migration Kit from Anthropic. The cause was a missing file that no step looked for: `.claude/settings.json`. It was one of 13 problems with the kit itself that the run exposed, and RUN-NOTES.md reports every one as fixed. The fix here sits in prompts 03 and 04, which check for the file and will not fan out work when it is absent.